Developers who worry about losing their past Claude Code terminal sessions when their team leaves Console-based access have nothing to export. CLI session history is kept locally, so it needs no transfer. What changes is the identity that Claude Code signs in with: every user gets a newly provisioned account, and anyone still logged in through the Console organization changes the login method to point at the new organization. Those two steps make up the move from Claude Console (API) to Claude Enterprise.